**Cowork in the cloud and your account**

Claude Cowork in the cloud runs Claude's work on Anthropic's servers and saves sessions and files to the user's Claude account. Since sessions follow the account, the user can switch surfaces in the middle of a task, for example from desktop to web or mobile. On Pro, Max, and Ultra plans, tasks started on a computer before October 6, 2026 stay on that computer.